**One model string for Claude Opus 5.5 across clouds?**

*Moving Claude Opus 5.5 calls from the Claude API to Microsoft Foundry and Google Cloud. Different model names each time?*

No, those platforms share one model ID, the string that identifies the model in a request. Use `claude-opus-5-5` on all of these:

- Claude API
- Microsoft Foundry
- Claude Platform on AWS
- Claude Models on Google Cloud (Google managed)
- Claude Models on Google Cloud (Anthropic managed)

Amazon Bedrock is the exception. There, Claude Opus 5.5 is `anthropic.claude-opus-5-5`, and on Amazon Bedrock (bedrock-runtime) it is `global.anthropic.claude-opus-5-5`. Keep Claude Platform on AWS separate from Bedrock in your configuration, because the former takes the unprefixed `claude-opus-5-5`.